A missing "(1M context)" label next to Opus in Claude Code does not mean that the context window shrank. Release 2.1.283, dated September 25, 2026, removed those words in cases where Opus already has a 1M context window, and it left the window unchanged. The removal applied to the Default model's name and to the Opus row of the `/model` picker.